After her university moved to a new proxy server, Aiko, a research software engineer, exported `HTTPS_PROXY` with the new address and launched Claude Code. Requests still went to the retired server. Looking through her shell profile, she found an old line that sets `https_proxy` in lowercase.

Claude Code accepts proxy variables in both spellings, uppercase and lowercase. When several are present, it uses the first one that is set, checking in this order:

1. `https_proxy`
2. `HTTPS_PROXY`
3. `http_proxy`
4. `HTTP_PROXY`

Aiko's stale lowercase `https_proxy` comes first, so it won over her new `HTTPS_PROXY`. She can remove the old line or update it to the new address. Because Claude Code reads shell variables once at startup, she then has to launch it again for the change to count.